`NODE_EXTRA_CA_CERTS` makes an installed Claude Code trust a corporate CA bundle for its API requests, which matters behind a proxy that performs TLS inspection. Set it to the path of the PEM file with your proxy's CA.

On macOS or Linux:

```bash
export NODE_EXTRA_CA_CERTS=/path/to/corporate-ca.pem
```

In Windows PowerShell:

```powershell
$env:NODE_EXTRA_CA_CERTS = 'C:\path\to\corporate-ca.pem'
```